Tomasz runs IT for a small video production studio on a Claude Team plan. Several editors still use personal Claude accounts under the studio's email domain, and he has been searching the admin settings for a way to pull those accounts into the organization himself.

A Team plan admin can't do that. Domain claiming, in which an admin claims and migrates existing personal accounts (Free, Pro and Max) on a verified domain, is supported on Claude Enterprise plans only.

Two things remain open to Tomasz on the Team plan. He can verify the studio's domain and block new personal accounts from being created on it. For the accounts that already exist, the editors can migrate their own personal accounts voluntarily. He can ask them to make the move, but he can't claim or migrate the accounts for them.